**What's with the half-numbered step in `/claude-api hillclimb`? Looks optional.**

It is a hard prerequisite. Step 0.5, titled "Prove the eval can be climbed", holds the checks that must pass before round 1 of hill-climbing a Claude-powered app, where each round changes the app and reruns a fixed eval. Every check corresponds to a measurement failure that has silently wrecked a run. They include showing that the eval's noise floor is small enough to detect the win you want, probing that the mechanism the score depends on (a tool or memory store, say) is wired up, recomputing the headline number from raw per-case results, and spot-checking the grading on baseline failures.